`CLAUDE_CODE_DISABLE_WINDOWS_SHELL_LAUNCHER`, set to `1`, makes Claude Code on Windows start PowerShell tool commands directly, skipping the `cmd.exe` launcher it uses by default. That launcher is what allows a PowerShell command running in the background to carry over to the session's next process, for example when you background the session. With the variable set, a backgrounded PowerShell command ends once the session's process exits. Bash commands behave as before. Claude Code v2.1.269 or later is required.

```powershell
$env:CLAUDE_CODE_DISABLE_WINDOWS_SHELL_LAUNCHER = "1"
claude
```